A `5xx` status from `POST /v1/organizations/plugins` is no proof that the upload was discarded. In the Claude Enterprise Plugins API, any `5xx` other than `503` with `registration_pending` (which has its own handling) means the plugin might have been created. The next step is to find out whether the upload was stored. Automation has a second thing to account for: the SDK can send a failed upload again by itself, so one call in your code may correspond to more than one attempt.